An ID shaped like `vlt_011CZkZDLs7fYzm1hXNPeRjv` is what you must have in hand before a `wag` credential can be added in Claude Managed Agents. It identifies the vault that will hold the credential, so making that vault opens the setup for workload authorization grants (in beta on the Claude API, access on request). Python code gets the ID from the object returned by `client.beta.vaults.create`:

```python
vault = client.beta.vaults.create(display_name="Service accounts")
print(vault.id)
```